**Handover note for a new admin: the stages of linking and what Refresh can report**

You now look after our cloud accounts in Anthropic's Verification Portal. The portal links an AWS account, a Google Cloud project, or an Azure subscription, and linking always has three stages:

1. **Identify the account.** On the **Linked accounts** page, **Link account** lets you enter the account.
2. **Grant verification access.** Run the setup that the portal displays, and then click **I’ve granted access**.
3. **Verify.** Click **Verify**. Until verification succeeds, the attempt is saved only in your browser, so the other admins see the account as not linked.

Once an account is linked, you can refresh it. Be ready for the case where **Refresh** finishes and no Claude Platform organization gets linked. The portal shows one of two messages then, and the message determines the fix:

- “No Claude Platform organization was found for this account”
- “The Claude Platform organization on this account is already managed under another Verification Portal profile”

Suppose you create a Claude Platform organization, click **Refresh** right afterward, and see the first message. Because the organization is so new, the thing to do is come back in a few minutes and click **Refresh** again. That advice is tied to recent creation, so check when the organization was made before relying on it.

The second message is a different situation, with a different answer. It asks for a sign-in by an admin of that organization, or for a request to Anthropic support.